`ga4-attributed-credit-reconciliation` is one of the skills in GA4 Skills by Automations.app, a Claude marketplace plugin for Google Analytics 4 (GA4). The skill compares GA4 event-scoped attribution outcomes with session/first-user acquisition and with model changes. It diagnoses fractional credits and reporting discrepancies, and it does so without making causal claims.